**Our company wants Enterprise Frontier Safeguards, and a friend of mine is curious about it just for himself. Where does each of us sign up, and does submitting the form mean we're in?**

The two of you take different routes. A company applies for Anthropic's Enterprise Frontier Safeguards (EFS) using the form in the Verification Portal. An individual such as your friend can register interest through the form on the claude.com EFS page, at https://claude.com/form/enterprise-frontier-safeguards.

Submitting is not the same as being accepted. Anthropic states that completing the form does not guarantee your organization access to the controls, and EFS is rolling out to eligible customers in phases. For more information, Anthropic asks customers to reach out to their account team.